The bid comparison in the supplier-quote-request skill of the Claude for Manufacturing plugin may run on the bids in hand. If a supplier has not responded, the comparison has to say so, as in the skill's example: "2 of 3 bids; Example Metalworks has not responded, 6 days past the 28 Oct due date". The decision stays with the buyer, and that includes the choice of whether to wait for the missing bid.